The Oracle AI Data Platform Workbench Engineer Agent is a 37-skill Claude Code plugin from Oracle for Oracle AI Data Platform (AIDP) Workbench. Beyond running Spark SQL, pipelines and platform governance, it covers three further areas. These are native Git, bundles, and MLOps/MLflow, which the plugin's marketplace listing adds after its description of governance.